How can an agent's commands reach a service without the secret ever sitting in the sandbox? On a self-hosted Claude Managed Agents server, the sandbox gets a stand-in value, and a proxy on the path to the internet supplies the true secret in requests bound for the hosts named on the credential. The proxy is the `cma-egress` egress gateway, which has to be turned on. The feature that works this way is the environment variable credential.